A freelance developer named Oskar has an empty Node.js project and a client who wants Claude reached through Google Vertex AI. Before writing any logic, he needs the right dependency installed and the right class in scope.

The dependency is the Anthropic SDK for Google Vertex, a TypeScript/JavaScript library published on npm as `@anthropic-ai/vertex-sdk`. One command adds it to the project:

```sh
npm install @anthropic-ai/vertex-sdk
```

The client class, the object through which his code sends requests to Claude, is called `AnthropicVertex`. It is a named import, written in braces at the top of his file:

```js
import { AnthropicVertex } from '@anthropic-ai/vertex-sdk';
```

With the install finished and that import line in place, Oskar can create a client with `new AnthropicVertex()` and move on to sending messages.